According to the Baseline step of the single-agent-loop-kit, real transcripts make the best eval tasks, and recorded production events that can be replayed give the most realistic state. No real request becomes a task as it stands. Each one is first rewritten onto the test accounts and records, because real names, order numbers and addresses are kept out of task files and traces, and they would not exist in a sandbox anyway.